**150 candidates, 5 results**

Five documents come back from each search in the Claude Cookbook's Python RAG tutorial for Claude and MongoDB (March 2024), and they are picked from a pool of 150 candidates. Two separate settings produce those numbers. The size of the candidate pool is `numCandidates`, and the number of matches returned is `limit`. Both sit beside the index name, the embedded user query and the embedding field path in the pipeline's `$vectorSearch` stage:

```python
{"$vectorSearch": {"index": "vector_index", "queryVector": query_embedding,
                   "path": "embedding", "numCandidates": 150, "limit": 5}}
```